**Trimming thinking from either end**

Five thinking blocks, A through E, have accumulated in a Claude Fable 5.1 conversation. Sending C, D, and E is fine. So is sending A and B, or none. Sending A, B, D, and E fails, since D now follows B although C preceded it originally. The first block sent is exempt from this predecessor test, and the blocks themselves aren't compared as content. The prefix check's requirement here is that the thinking sent forms an unbroken run.